**Q: I'm building the per-user config table behind our Claude for Office bootstrap endpoint. Email address is the right key for that, isn't it?**

No, use the `oid` claim. When the manifest sets `entra_sso=1`, the Claude for Office add-in sends the user's Entra token to the bootstrap endpoint, the handler you host to return that user's config. The token's `oid` claim is the user's stable object ID, and the claude-for-msft-365-install plugin's bootstrap command names it as the lookup key.

The email claims, `upn` and `preferred_username`, can change, while `oid` doesn't. A table keyed on email can stop matching a person whose address changes. Validate the JWT first, then read `oid` and look the user up with it.